**Why a member lacks a Required plugin on Claude Enterprise**

A plugin marked **Required** across a Claude Enterprise organization can still be absent for a member whose only group has it set to **Not available**. Likewise, a plugin that is **Not available** to the organization can reach one group as **Required** or **Installed by default**. Both outcomes follow from one precedence rule, group over organization: for a group's members, the group's availability takes the place of the organization-wide one, including when it is stricter.